**I know how to turn on prompt caching with `cache_control` in the Messages API. What's the equivalent step for Managed Agents, and how would I tell it's working?**

No opt-in step is needed. Prompt caching, which reuses already-processed prompt prefixes, is always on in Managed Agents on Claude Platform. That differs from the Messages API, where you have to request it with `cache_control`.

Cache entries in Managed Agents use a 5-minute lifetime by default. To see caching activity, look at the session's usage, where cache reads and cache writes both show up.

Prompt caching in Managed Agents has beta status on the Claude API, Claude Platform on AWS, and Claude Models on Google Cloud (Anthropic managed), and it covers all models.